On his first week at a new employer, data engineer Kwame tries to pull a Claude session down to his workstation the way he did at his last job. His terminal answers `Remote Control may not be available for this organization`, and he wonders whether his laptop is misconfigured.

The cause sits at the organization level. When Claude Code's `--teleport` flag shows `Remote Control may not be available for this organization`, it means an Owner has not enabled cloud sessions for the organization. A cloud session is a Claude Code session running on cloud infrastructure, and `--teleport` connects through the same Remote Control session infrastructure that those sessions use, which is why the error mentions Remote Control. Kwame's next step is to ask an Owner of his organization about enabling cloud sessions.